**How do I redact a specific version of a memory through the Claude API?**

Send a POST request to the beta Redact a Memory Version endpoint:

```
POST /v1/memory_stores/{memory_store_id}/memory_versions/{memory_version_id}/redact
```

A memory version is one entry in a memory's history, recording a single change and who made it. The URL identifies the version through its memory store, so you need both the store's ID (`memstore_...`) and the version's ID (`memver_...`). The endpoint is part of the beta API, and Anthropic's example requests carry the header `anthropic-beta: agent-memory-2026-07-22`. A successful call returns status 200 with the memory version as a `BetaManagedAgentsMemoryVersion` object.